**The `voyageai` Python package**

`voyageai` is Voyage AI's official Python package for obtaining text embeddings. Anthropic's Claude Cookbooks embeddings guide installs it with this command:

```bash
pip install -U voyageai
```

A client object is then created and used to embed texts:

```python
import voyageai

vo = voyageai.Client()
```

Called with no arguments, the client automatically uses the `VOYAGE_API_KEY` environment variable. As an alternative, the key can be given directly with `voyageai.Client(api_key="<your secret key>")`.